**Inspect the history before choosing what to remove**

Retry code for a Claude Opus 5.5 agent that gets a 400 over a rejected thinking block should first ask two questions of the `messages` array. Does any message have `role: "system"`? Do two consecutive messages share a role? A yes to either means all thinking blocks have to go. With two noes, removal starts at the rejected block and continues to the end of the history. This procedure is strip-and-retry, the recovery from a preserved-thinking 400 in the Claude API.